# Troubleshooting artifact records in the compliance activity feed

These entries apply to artifact activities returned by the Claude API's `GET /v1/compliance/activities` endpoint.

## A comment record contains no comment text

This is expected. `claude_artifact_commented` logs that a user added a comment, changed a thread's resolved state, deleted a thread or took a similar action on a published artifact, and it names that user as `actor`. The text of the comment is stored with the artifact and is not part of the activity record.

## `claude_artifact_comment_id` is missing

The comment ID is set when the activity concerns a specific comment: a new one, an author's edit of one, or an existing comment sent to Claude or withdrawn from Claude. Thread-level actions performed without a comment leave it out. These include resolve, reopen, deletion, an activation change, and a resolve by a Claude session. Look to the optional `claude_artifact_comment_thread_id` to identify the thread.

## One artifact shows two deletion records

A published artifact can have more than one `claude_published_artifact_deleted` activity, for instance when its deletion is retried. To count artifacts rather than events, group by `claude_published_artifact_id`.

## A deletion record appears, but the creator deleted nothing

`claude_published_artifact_deleted` records unpublishing as well as deletion, and the creator is only one possible origin. An organization admin, the Compliance API, or Anthropic (for example, removing an artifact for a policy violation) can also produce it.

## A failed-access record names no artifact or cause

In `claude_artifact_access_failed`, which logs a failed attempt to access an artifact, `claude_artifact_id` and `claude_artifact_version_id` are filled in only when known. The `reason` for the denial is included only when it was recorded.